Reviewing a junior colleague's pull request, Hannah, a senior engineer at a property management company, sees that their Zoom chat bot reads each incoming request and acts on its contents immediately. She suspects that steps are missing at the very start.

The handler checklist in the Team Chat webhook events reference confirms it. That reference belongs to the partner-built Zoom plugin in Anthropic's knowledge-work-plugins GitHub repository and covers the Zoom Chatbot API. A handler is the code that receives webhook requests, and the payload is the data that a request carries. The checklist opens with two items:

- "Verify the request (per Zoom's verification guidance)."
- "Parse payload carefully (treat as untrusted input)."

Hannah asks for both changes. The handler should verify each request by following Zoom's own verification guidance, and it should parse the payload with care, because the checklist classes that data as untrusted input.